**Same request, two Opus versions: is my comparison fair?**

*I'm benchmarking Claude Opus 4.8 against Claude Opus 5 from a Ruby script. Only the model changes between runs, and neither request includes a `thinking` parameter. Both should be running the same way, right?*

They aren't. An omitted `thinking` parameter means different things on these versions of Opus. On Claude Opus 4.8, and on Opus 4.7 too, omitting it means no thinking. On Claude Opus 5, thinking is on by default: omitting it runs adaptive thinking, exactly as if you had sent `thinking: { type: "adaptive" }`.

For a run where both models think, send `thinking: { type: "adaptive" }` to each. For a run where neither does, Claude Opus 5 needs `thinking: { type: "disabled" }`, which it accepts only at effort `high` or lower.